Clinic administrator Yusuf signs off on the staffing budget, and he dislikes tools that silently "repair" a spreadsheet. He wants help with a broken formula, but he also wants to pick the number that goes in.

Claude for Excel fits that requirement. When this spreadsheet sidebar, available on all paid plans, deals with a formula error, it doesn't simply fix it and move on. It explains the root cause, presents the options, and leaves the decision to the user, who keeps control of what changes.

Claude Academy's HR headcount planning tutorial gives a concrete case. For a #REF! error, meaning a broken cell reference, Claude offered three choices: 0, 1, or a custom value. Yusuf can point Claude to his broken cell, read the explanation, and choose among the options it shows him.